Rosa heads quality assurance at a ticketing startup. She is drafting a recommendation on automated pull request checks and wants to know what early users liked and what they complained about.

Anthropic summarized that feedback when Code Review, a Claude Code feature that reviews pull requests, became generally available on October 15, 2026. According to Anthropic, teams using it during the research preview said it was catching real issues before a human reviewer looked at the pull request. They also had three requests: reviews that were quieter, sized to each change, and faster.

Anthropic says it responded with shorter review times, clear and concise findings, and a choice of Quick, Standard or Deep review for each repository. Rosa's recommendation can list both the praise and the three complaints, attributed to Anthropic's report of what preview teams said.